**Q: Reviewing `retryWithBackoff` from the Zoom plugin for Claude. It doesn't retry 400s or 404s, does it?**

Right, it doesn't. In the common-errors reference of that partner-built plugin, the function retries only errors with status 500 or above, or status 429. It rethrows non-retryable errors immediately and rethrows the error on the final attempt. Each wait is `baseDelay * Math.pow(2, attempt - 1)` milliseconds plus jitter, a random extra of up to 1000 ms. The defaults are `maxRetries = 3` and `baseDelay = 1000`.

```javascript
async function retryWithBackoff(fn, maxRetries = 3, baseDelay = 1000) {
  for (let attempt = 1; attempt <= maxRetries; attempt++) {
    try {
      return await fn();
    } catch (error) {
      const isRetryable = error.status >= 500 || error.status === 429;
      
      if (!isRetryable || attempt === maxRetries) {
        throw error;
      }
      
      const delay = baseDelay * Math.pow(2, attempt - 1);
      const jitter = Math.random() * 1000;  // Add randomness
      
      console.log(`Retry attempt ${attempt} after ${delay + jitter}ms`);
      await sleep(delay + jitter);
    }
  }
}

function sleep(ms) {
  return new Promise(resolve => setTimeout(resolve, ms));
}
```